**Q: If I slice a receipt into two pictures, can a single question still pull several fields out of it? I'd like a concrete result, not theory.**

The Claude Cookbook's vision notebook (published May 8, 2024) recorded one. A receipt was split into two PNG images, and both were sent as `image` content blocks in a single `user` message through the Claude Messages API, using the Python SDK with the model set to `claude-opus-5-5`. The text block after them read "Output the name of the restaurant and the total." Claude's reply covered both items: "The name of the restaurant is The Breakfast Club and the total amount on the receipt is $78.86." One request with two image chunks was enough to return both fields.